Carlos calls a tool on his local Model Context Protocol (MCP) server, and the tool behaves as if it never received his argument. The command itself ran, so he starts debugging the server code.

The cause is a typo, and the hint is on stderr. With an ad-hoc stdio target, meaning a server command given directly on the command line such as `node build/index.js`, the MCP Inspector CLI forwards any flag that it doesn't define to the server command. Carlos typed `--tool-agr`, so it went to the server. When a forwarded flag looks like a misspelled Inspector option, the CLI warns and still runs:

```text
warning: --tool-agr was passed to the server; did you mean --tool-arg?
```

The corrected command delivers the argument to the tool:

```bash
mcp-inspector --cli node build/index.js --method tools/call --tool-name mytool --tool-arg count=1
```